Passengers of a ferry operator write in about missed sailings, vehicle bookings and lost bags. The developer asked Claude to pick among "Travel", "Trips" and "Service", and now keeps rewording the instructions because nearly identical messages land in different queues.

The labels are the weak point. In support ticket routing on the Claude API, Claude's ability to route tickets effectively is directly proportional to how well-defined the system's categories are. A well-defined list of user intent categories, each naming what the customer is trying to accomplish, is crucial for accurate classification. "Travel" and "Trips" overlap, and neither says what belongs in it. The fix is to rebuild the list before touching anything else. The developer might define booking changes, sailing status inquiries, lost property and complaints, state what each one covers, and give Claude those definitions to classify against.